Slack, Notion, Figma, Asana and Atlassian are among the 15 connectors that a Claude admin can currently roll out centrally instead of having each person authenticate. The other ten are Amplitude, Canva, Crossbeam, Datadog, Granola, Linear, Lovable, Monday.com, Supabase and Unblocked. The list isn't closed, since adding support is open to any MCP provider. The feature that provisions them is Enterprise-managed auth, offered on Team and Enterprise plans.